The separate chat and Cowork experience ends on February 1, 2027 for Claude Team organizations, apart from those with zero data retention. On that date the organization moves to unified Claude, where chat and Cowork are one experience, and Cloud code execution and file creation is on even if it was saved off. Owners can still limit network access, connectors, scheduled tasks, and Computer access. Ahead of the date, users should type "/export" in each Cowork task on their computer that they want to keep.